Chats remain on the user's computer when a Claude for Government session in Claude Desktop ends, and getting reconnected takes a short trip through the browser. The sign-in is completed in the browser window that opens, after which the app reconnects. To open that browser and start the process, the user selects the button in Claude Desktop labeled **Sign in again**.